Plugin skills for Claude for commerce load whenever a Claude Code conversation matches them. The plugin, which ships with Anthropic's open-source blueprint for shopping and merchant agents, has six of these skills alongside its four commands. Their topics are:

1. Architecture
2. Prompt caching
3. UI as tools
4. Trust and safety
5. Evals
6. Merchant operations